**SessionStart hooks with the `compact` source in Claude Code**

SessionStart hooks that match the `compact` source are run by Claude Code when a session compacts, and their output is added to the compacted context. Context that hooks contributed earlier in the session is treated differently: compaction summarizes it together with the rest of the conversation history instead of keeping it as it was.